Product photos on Dmitri's online furniture shop are stored in the format they were uploaded in, and he wants them converted to WebP. He doesn't know where in the upload code the conversion belongs or whether it needs another library.

Plan mode in Claude Code, where Claude can't edit files, suits open questions like these. Dmitri presses Shift + Tab until the status bar shows "plan mode on" and writes:

```
I need to add WebP conversion to our image upload pipeline. Figure out where in the pipeline it should happen, whether we need new dependencies, and how to approach it.
```

The prompt states the goal and hands Claude the three unknowns. Claude reads the relevant files, runs some web searches, and gives back a plan of action, which Dmitri reviews before approving.